Memory differs in scope from context editing and compaction, the other two context-management patterns for long-running Claude API agents. Memory provides persistence across sessions. The other two act inside one session: context editing prunes stale turns, and compaction summarizes earlier context when the conversation is near the context window limit. The patterns are not exclusive, and many long-running agents use all three.